**Fresh project for EFS plus one older linked project. Which needs Google's data settings checked?**

*Only the new project calls Claude, so I planned to look at that one alone.*

Look at the older one. To offer Enterprise Frontier Safeguards (EFS, in beta, which Google Cloud calls Preview), you need Google's data retention and data sharing settings off for Claude models in every project you linked to your Anthropic organization. If they aren't off, Anthropic can retain that project's requests outside your bucket.

A new project needs no change, because both settings start off there. In the older project, turn off whichever is on.

One exception applies: if your organization uses the Cyber Verification Program, ask your Anthropic account team before you change either setting.